`claude.googleapis.com` is the host for Claude Models on Google Cloud (Anthropic managed), the offering in which Anthropic operates the Claude API for a Google Cloud project. Request URLs on this host carry your workspace ID and finish with a Claude API path. One example of that ending is `.../invoke/v1/messages`.